A warehouse supervisor named Gabriel tries talking to Claude near the loading dock. His words come out garbled, and Claude cuts in before he finishes a sentence.

Both symptoms have fixes in Claude's voice mode. For poor recognition, Gabriel should find a reasonably quiet spot or switch to push-to-talk, where he holds a button while speaking and lets go when done. He should also confirm that his device's microphone permissions are enabled for Claude, and speak clearly at a normal pace. For the interruptions, he can pause less between thoughts, use push-to-talk for more control over when Claude listens, or move somewhere quieter, since background noise can sometimes trigger false interruptions.